An AI vendor's terms may allow it to train on inputs, and adding AI to a feature may create a use case that is not yet in the registry or that triggers an AIA requirement (an AI governance check done before shipping). Useful catch questions here are whether an AI addendum exists, which data enters the model, and whether the AI assists a person or acts automatically. Such requests are flagged and routed to `/ai-governance-legal:use-case-triage` by the `is-this-a-problem` skill in Anthropic's product-legal plugin, part of anthropics/claude-for-legal.